Exit code 0 from `claude -p`, Claude Code's non-interactive mode, doesn't guarantee that a background subagent's work made it into the answer. The run may have hit the default 10-minute limit on waiting and stopped that work. A longer wait comes from a higher millisecond value in an environment variable, such as `CLAUDE_CODE_PRINT_BG_WAIT_CEILING_MS=1800000 claude -p "<prompt>"` for 30 minutes. To confirm the cause, check stderr for a line that names the stopped work and starts with `Background tasks still running`.